**One full review, then short updates**

Reading a complete review on every cycle is unnecessary when the agent remembers what it said last time. A repository can get a single full pass at the start, after which each scheduled cycle delivers only a brief follow-up. To show that nothing was forgotten, every follow-up repeats back the findings of the review before it, having resumed that run's session. This baseline-then-follow-up pattern is how the Claude Cookbook's scheduled repository reviewer works, using resumed sessions in the Claude Agent SDK for Python.